A desktop support specialist at a behavioral health provider wants visible proof that add-ons and local servers are off on a managed Mac before signing off on the Cowork (local mode) rollout for the Claude Enterprise HIPAA configuration.

Two checks cover these Claude Desktop policy keys, and the order matters. After quitting and reopening Claude Desktop, she tests `isDesktopExtensionEnabled` first: in a browser on that computer, she opens the **Extensions** page in **Settings** (claude.ai/desktop/settings/desktop/extensions), and Claude Desktop shows "Extensions are disabled on this device". Once that check passes, she tests `isLocalDevMcpEnabled` by opening the **Local MCP servers** settings (claude.ai/desktop/settings/desktop/developer) in the browser, where Claude Desktop shows a notice that developer MCP servers are disabled on this device. Both checks show only that the feature is off on that computer, not which setting turned it off.